If you use Claude Science on a Team or Enterprise plan and can't find the interactive viewers, the option to comment on a result, or the editor for LaTeX documents, ask an Owner of your organization to look at **Organization settings > Artifacts**. On those two plans, all three features work only while **Artifacts** is on.